Omar is designing a database table that mirrors the Plugin configuration of his Claude Enterprise organization. He added a column for each setting's ID, but he cannot find anything in the API response to put in it.

There is no such value. The Set Plugin Installation Setting endpoint of the Claude Plugins API (`POST /v1/organizations/plugins/{plugin_id}/installation_settings/{target}`) returns a `BetaPluginInstallationSetting` object, which is the installation setting that an organization-owned Plugin holds for one target. The object has no ID of its own. It is addressed by two things together: the Plugin's ID and the target, which is the whole organization or one RBAC Group.

Omar can drop the column and use the pair of Plugin ID and target as his table's key. The Plugins API serves Claude Enterprise organizations only, excluding those with HIPAA readiness enabled.